**I'm new to using Claude for sales work. How do I keep the competitor battlecards from reading like they could belong to any company?**

Give Claude context about your situation. For battlecards (the per-competitor reference sheets that reps use on sales calls) to reflect real selling situations, Claude needs three kinds of detail: what your product is, who the competitor is, and what your typical sales scenarios look like.

If you are building a card against a competitor such as BackupPro, describe your own product, share what you know about BackupPro, and explain how deals against them usually unfold. Connecting a CRM so that Claude can read your closed-lost deals also gives it real deals to work from.